**Python setup for automatic Resumable Messages**

In the Anthropic Python SDK, `BetaAutoResumeMiddleware(max_resumes=3)` goes in the client's `middleware` list and allows each Resumable Messages turn (a Claude API beta) up to three resuming requests. Calls then go through `client.beta.messages`, and `stop_details` on the final message shows how the turn stopped, since it can still be unfinished.

```python
from anthropic import Anthropic, BetaAutoResumeMiddleware

client = Anthropic(middleware=[BetaAutoResumeMiddleware(max_resumes=3)])

with client.beta.messages.stream(
    model="claude-opus-5-6",
    max_tokens=32768,
    messages=[{"role": "user", "content": "Write a 20,000-word guide to SQL indexes."}],
) as stream:
    response = stream.get_final_message()

print(response.stop_details)
```